**Q: We have `import httpx` all over the app, plus `respx` mocks and Sentry. Is there a way to move to `anthropic` 1.x without rewriting every import?**

Yes. The `anthropic` Python SDK 1.x uses `httpx2`, the maintained fork of `httpx`, and that package offers an alias as an alternative to import edits. Call it at the top of an application entry point:

```python
import httpx2

httpx2.alias_httpx()
```

The alias also covers instrumentation and mocking tools that work by patching `httpx`, such as `respx`, `pytest-httpx`, `vcrpy`, OpenTelemetry and Sentry, which matters for your setup. Since the entry point now imports `httpx2` directly, declare `httpx2>=2.0` as a dependency. Choosing between the alias and editing imports is the project owner's call, so state which one you picked when the upgrade is reviewed.